Live translation in the Claude mobile apps keeps text rather than audio. Once what both people say has been converted to text, Anthropic deletes the audio, even if the user has chosen to share voice recordings. The conversation is saved as text in the user's chat history, and live translation chats aren't used for training. The feature, which translates in-person conversations on one shared phone, is in beta on Pro, Max, and Ultra plans, in Claude for iOS (iPhone only) and Claude for Android.